The `java-lsp` skill is included in MSApps Java LSP, a plugin in the Claude marketplace. Its description instructs Claude to use the skill "whenever Claude needs semantic intelligence on Java source", and it names five kinds: compile errors, type info, go-to-definition, find-references and call-graph context. The description also lists trigger phrases, the wording that should prompt use of the skill, and these include "Java LSP" and "jdtls".